To warn users about oversized uploads, a grant writing tool checks how long each prompt is before sending it. The code deep-copies the request and deletes the part that says which nonprofit's account pays, out of fear that the size check would reject an unexpected field.

That cleanup step can go. The field is `billing_policy`, part of Linked billing, a beta Claude Platform OAuth feature that lets a customer's Claude organization pay for usage. The Claude API's token counting endpoint, `/v1/messages/count_tokens`, accepts `billing_policy`, so it doesn't need to be removed before counting tokens.

One condition applies: the counting request must carry the beta header `user-profiles-billing-2026-10-01`. With the header present, the endpoint takes the field and ignores it.